Prefetch describes running tools before the model asks for them. When an application can predict the first tool calls of a Claude API agent's task, it executes them ahead of the first model call and includes the results in the first user turn. The calls that would have requested that data are no longer needed. The tradeoff is size: the prefetched results add input tokens to every call that remains.